**`$.ui.ask` and the hook time limit**

`$.ui.ask`, the method a Claude Code mod uses to ask the user a question, has a useful property: the time a hook spends waiting inside it is not counted against the hook's time limit. Awaiting a promise the mod created itself is counted. Since Claude Code skips a hook that times out, a command being held would then run, unless a `.catch` handler chained onto the registration returned by `on` refuses it.